An agent that triages alerts, answers messages or reacts to new email usually does not need strict ordering or exactly-once guarantees from its event source. For most work of this kind, it is enough that events are eventually consistent and that the client discards duplicates. That judgment comes from the Events extension for the Model Context Protocol (SEP-3415, created 2026-10-05), the extension through which MCP clients subscribe to upstream events so that an agent can react while the user is away.